A consultant is upgrading workflows for two clients, one reaching Claude through Amazon's cloud and the other through Google's. In Claude Code Action v1.0 each provider has its own switch under `with:`, and the model is named with `--model` inside `claude_args`, the input that passes Claude Code CLI arguments. For AWS Bedrock the switch is `use_bedrock: "true"`:

```yaml
- uses: anthropics/claude-code-action@v1
  with:
    use_bedrock: "true"
    claude_args: |
      --model anthropic.claude-4-0-sonnet-20250805-v1:0
```

Google Vertex AI uses `use_vertex: "true"`:

```yaml
- uses: anthropics/claude-code-action@v1
  with:
    use_vertex: "true"
    claude_args: |
      --model claude-4-0-sonnet@20250805
```

The model IDs in these migration guide examples are written differently. The Bedrock ID begins with `anthropic.` and ends in `-v1:0`, while the Vertex AI ID puts `@` before the date.